The head of security at an online payments startup has scripted responses for the attacks her team has seen before. What worries her is an attack nobody wrote a playbook for, launched by AI and moving in seconds.

Anthropic's Zero Trust for AI agents guide points to Agentic SOAR. SOAR stands for Security Orchestration, Automation, and Response, platforms that coordinate security tools and automate repetitive response work. The guide calls Agentic SOAR the next generation of these platforms, adding adaptive capabilities that respond to novel situations. According to the guide, this gives flexibility beyond existing playbooks and the adaptability to directly address malicious AI-driven attacks within seconds. Her scripted responses cover the known cases, and Agentic SOAR is meant to handle the situations those scripts did not anticipate.